**`initializeTimeoutMs` with the Agent SDK's `startup()`**

`initializeTimeoutMs` is the setting to check when an Agent SDK application that calls `startup()` fails with `Subprocess initialization did not complete within` a time limit. There are two workable choices. One is to set it long enough to cover Claude Code's whole start. The other is to leave it unset, in which case up to 10 minutes of reported hook time doesn't count toward the limit. Before TypeScript Agent SDK v0.3.304, all hook time counted.